On a Cardputer-Adv running the Cardputer Buddy app bundle from Anthropic's cwc-makers plugin, sprite frames are stored in `burst_frames.py`. Library code shared across the bundle, covering BLE (Bluetooth Low Energy), UI, state, protocol and chars, lives in files matching `buddy_*.py`. Booting leads to a launcher menu that takes the place of the UIFlow firmware's boot flow, and the file providing that menu is `/flash/main.py`.